**Q: Claude Code stopped noticing tool changes on my MCP server hours ago, though the server still works. The server is on protocol revision 2026-07-28. What's going on?**

The notification stream may have closed repeatedly. On the v2 Model Context Protocol (MCP) client runtime, the only runtime in Claude Code v2.1.323 or later, a server on revision 2026-07-28 delivers `list_changed` notifications (its signal that tools, prompts, or resources changed) over a stream that Claude Code holds open. Claude Code reopens the stream when it closes, but if it keeps closing, Claude Code can wait about six hours before trying again, or give up for that connection.

Meanwhile you keep the tools, prompts, and resources last fetched from the server. To get its changes sooner, reconnect the server from `/mcp`.